The employment-legal cold-start-interview skill (anthropics/claude-for-legal) tells Claude to pause for real answers whenever a question needs more than a quick tap. Claude is to say "This one needs a typed answer — I'll wait" and not move to the next question until the user responds. For uploads such as the handbook, termination memos or jurisdiction table, the user has three options: paste the contents, share a file path, or say "skip for now." A skip is flagged as a gap in the configuration so it can be filled later.